Zipped copies of a grant-writing plugin are being passed by hand to five fundraisers at a conservation charity, because the developer doesn't want all staff to have it yet. The Plugins API, available to Claude Enterprise organizations only, supports this trial through installation settings, which control who can use an organization-owned plugin.

Leave the organization-wide value at `not_available`. Then give the fundraisers' group its own setting, such as `auto_install`, with the group's `rbac_group_` ID as `{target}`:

```
POST /v1/organizations/plugins/{plugin_id}/installation_settings/{target}
```

Only that group's members get the plugin. When the trial ends, set the organization-wide value first, then remove the group's setting so the group follows the organization again:

```
DELETE /v1/organizations/plugins/{plugin_id}/installation_settings/{target}
```

Both calls need an Enterprise Admin API key with `write:plugins`. The group's ID comes from `GET /v1/organizations/rbac_groups`, which needs `read:rbac_groups`.